**Before and after: a Latin vocabulary question without its prefill (Python SDK)**

A prefill is an `assistant` message placed last in `messages`, which Claude then continues. On Claude Opus 4.5 it could force a one-letter reply:

```python
import anthropic

question = "What is Latin for ant? (A) Apoidea, (B) Rhopalocera, (C) Formicidae"

message = anthropic.Anthropic().messages.create(
    model="claude-opus-4-5-20251101",
    max_tokens=1,
    messages=[
        {"role": "user", "content": question},
        {"role": "assistant", "content": "The answer is ("},
    ],
)
```

Claude Fable 5.2 returns a 400 error for a prefill, so the request is rewritten:

```python
message = anthropic.Anthropic().messages.create(
    model="claude-fable-5-2",
    max_tokens=1024,
    system="Give only the letter of the right option.",
    messages=[{"role": "user", "content": question}],
)
letter = next(block.text for block in message.content if block.type == "text")
```

Besides the model ID, four things differ.

**The `assistant` message is gone.** The conversation now ends with the `user` message.

**The system prompt asks for the letter.** The request's `system` field is where to describe an output format other than schema-following JSON, or to ask for a direct answer with no preamble. It offers no guarantee about how the response begins, so the program should verify that `letter` is A, B, or C.

**The token limit is larger.** `max_tokens` has to cover the whole response. Thinking tokens count toward it on models where thinking is always on or on by default, and it's always on for Claude Fable 5.2. The `1024` here is an example value.

**The answer is found by type.** A `thinking` block can precede the `text` block, so the code takes the first block whose type is `text`. The letter stands alone and isn't joined to `The answer is (`.